The `pdf` skill is one of the skills in Anthropic's anthropics/skills GitHub repository, defined in `skills/pdf/SKILL.md`. A skill is a folder of instructions, scripts and resources that Claude loads dynamically for specialized tasks. This one's description says to use it whenever a user wants to do anything with PDF files, mentions a .pdf file or asks to produce one. The listed tasks are reading or extracting text and tables, merging, splitting, rotating pages, adding watermarks, creating PDFs, filling forms, encrypting/decrypting, extracting images, and OCR on scanned PDFs to make them searchable.